Who manages the offering, Anthropic or Google, decides which Google Cloud client a Rust project needs. The Anthropic Rust SDK is in beta and has one client for each case. If you use Claude Models on Google Cloud (Anthropic managed), enable the `google-cloud` Cargo feature and import `google_cloud`; note the hyphen in the first name and the underscore in the second. If you use Claude Models on Google Cloud (Google managed), the name is `vertex` for feature and module alike, and you set a region and a project on its builder:

```rust
use anthropic::platforms::vertex;

let client = vertex::ClientBuilder::from_env().region("global").project("my-project").build()?;
```